The `foundry` package is the Anthropic Go SDK's integration with Microsoft Foundry. Its constructor, `foundry.NewClient(cfg)`, reads a `foundry.ClientConfig` on which you set `Resource` and one form of authentication: `APIKey`, or `AzureADTokenProvider` for Microsoft Entra ID. The `ANTHROPIC_FOUNDRY_API_KEY` and `ANTHROPIC_FOUNDRY_RESOURCE` environment variables are an alternative to setting the key and resource on the config.

```go
import "github.com/anthropics/anthropic-sdk-go/v2/foundry"
```